**Using a gcloud access token to add a workspace to a Claude telemetry destination**

An access token from `gcloud auth application-default print-access-token` authorizes the request when a workspace is added to a Claude telemetry destination on Google Cloud (Anthropic managed). The project comes from `$ANTHROPIC_GOOGLE_CLOUD_PROJECT`, and `$DESTINATION_ID` and `$WORKSPACE_ID` hold the `tdst_...` and `wrkspc_...` IDs. The POST has no body.

```bash
curl https://claude.googleapis.com/v1/projects/$ANTHROPIC_GOOGLE_CLOUD_PROJECT/locations/global/claudeOrganization/invoke/v1/organizations/telemetry_destinations/$DESTINATION_ID/workspaces/$WORKSPACE_ID \
    -X POST \
    -H 'Content-Length: 0' \
    -H 'anthropic-version: 2026-10-21' \
    -H "Authorization: Bearer $(gcloud auth application-default print-access-token)"
```

That command is the Google Cloud version of Add a Telemetry Destination Workspace.